# Issuer Validation in MCP Authorization

The Model Context Protocol (MCP) authorization specification, version 2026-07-28, defines an OAuth-based flow for HTTP-based transports. Authorization is optional in MCP, and STDIO implementations SHOULD NOT follow this flow. In the flow, an MCP client sends the user's browser (the user-agent) to an authorization server, which redirects back with an authorization code that the client exchanges for an access token. The client checks the issuer along the way, in two stages.

**Stage one happens before the redirect.** The client MUST record the `issuer` value from the validated metadata document of the authorization server it selected. That value is associated with the same per-request record that holds the PKCE code verifier (the `code_verifier` sent later in the token request) and, if one is used, the `state` value. The later check relies on this value being authentic. An expected issuer taken from an unvalidated source gives no protection.

**Stage two happens when the response arrives.** The client MUST apply the validation in RFC 9207 Section 2.4 before it transmits the authorization code to any token endpoint. The outcome depends on the `iss` parameter, which names the issuer in the response, and on the metadata field that advertises it:

| `authorization_response_iss_parameter_supported` | `iss` | Client action |
| - | - | - |
| `true` | present | Compare to the recorded issuer |
| `true` | absent | Reject the response |
| `false` or absent | present | Compare to the recorded issuer |
| `false` or absent | absent | Proceed |

The comparison is simple string comparison as defined in RFC 3986 Section 6.2.1. The third row uses the local-policy provision of RFC 9207 Section 2.4. MCP compares a present `iss` regardless of advertisement so as to accommodate authorization servers that emit `iss` before updating their metadata.